**System & App Protection Override for Claude Code computer use**

**System & App Protection Override** is where Accessibility is granted for computer use in the Claude Code CLI on macOS 27.3 or later. Open **System Settings > Privacy & Security > System & App Protection Override**, click **+**, and add your terminal app. Then click **Override System Protections**, which lets the terminal app control your whole Mac. Avoid **Choose Apps**, since Claude can't click or type reliably with it. If you already clicked it, remove the terminal app from the list and add it again with **+**. Computer use is in public beta on Team and Enterprise plans.